Searching the launch script's environment for a per-session credential turns up nothing, and an engineer at a restaurant-menu design app is tempted to pass the broader environment key instead. She is using the spawn-script setup of Claude Managed Agents (beta), where `ant beta:worker poll --on-work` calls her script for each claimed work item.

The credential arrives by another path. The work item comes in as JSON on standard input, and it can carry a `secret` that Anthropic issues for that session. The script extracts and exports it:

```bash
ANTHROPIC_WORK_SECRET="$(jq -r '.secret // empty')"
export ANTHROPIC_WORK_SECRET
```

Since these lines run on the poller host, `jq` must be installed there. The worker in the sandbox authenticates with the secret, so the environment key stays on the host. The secret goes only into the sandbox serving that session and is never logged.